A backend engineer is writing a small HTTP wrapper so that a support dashboard can show how an agent's saved notes changed. He has the URL and his AWS credentials worked out, but he is unsure which Anthropic-specific headers to attach.

The call he needs is List Memory Versions on Amazon Bedrock, a beta endpoint of the Claude API that lists the recorded changes in a memory store. Anthropic's example request for it carries two such headers:

```
anthropic-version: 2026-10-21
anthropic-beta: managed-agents-2026-04-01
```

The dates differ, so they are easy to swap by mistake: `2026-10-21` is the value for `anthropic-version`, while `managed-agents-2026-04-01` belongs in `anthropic-beta`. Both headers are marked optional for this endpoint, and copying the pair from the example gives his wrapper the same request shape as the documented call. With curl, each one is passed using `-H`.